**We're halfway through swapping the CA we supplied for our MCP tunnel and want to back out. Is that possible?**

Yes, provided the old certificate authority (CA) is still active and has more than 90 days left. On a Claude Enterprise MCP tunnel, you repeat setup and the check step with the old CA.

On Helm, set `certificates.caSecret` to the old Secret's name, run setup again, then redo the verification and restart with the old `ca.crt`. On Docker Compose, repeat both steps with the old CA's files, and copy the certificate to each added host.

Complete this before anyone revokes the new CA, and leave the old CA unrevoked. Last, revoke the unused certificate and, on Helm, delete the new Secret.